Rather than upgrade every customer at once, Carlos wants to move his CRM's Claude connector to the newer protocol a few accounts at a time, so that those accounts can exchange files with Claude first.

File transfers use the experimental MCP extension `io.modelcontextprotocol/files` and require MCP revision 2026-07-28, and a staged rollout is allowed. A server advertises the extension in its `server/discover` response, which normally has to be the same for every account. The exception is a server that turns on revision 2026-07-28 account by account. Carlos then responds to accounts that don't have the revision with error `-32022`, sent as a JSON body with HTTP status `400`, and lists the revisions they can use in `data.supported`. His server must still answer `server/discover` well within two seconds, and in the same way on every instance.